There are four ways to get document data into the user message that a deployment sends to a new session. A document to be fetched is named under `url`, an earlier upload is referenced by `file_id` under `file`, plain text is placed in `data` under `text`, and base64-encoded `data` goes under `base64` with its MIME type in `media_type`, for example "application/pdf". In the Anthropic Terraform provider these are the options for `initial_events.user_message.content.document.source` on `anthropic_beta_deployment`.

```terraform
document = {
  source = {
    base64 = {
      data       = "..."
      media_type = "application/pdf"
    }
  }
}
```